Prompt caching on Claude Haiku 5.5 has separate prices for writing to the cache and reading from it, quoted per million tokens (MTok). For prompts up to 100,000 tokens, a 5-minute cache write costs $0.125 / MTok, a 1-hour cache write costs $0.20 / MTok, and a cache read costs $0.01 / MTok. For prompts over 100,000 tokens, the same three operations cost $0.625, $1, and $0.05 / MTok.